**Code review: an incident script for the Spend Limits API (Python SDK)**

The submitted script runs in a Claude Enterprise organization when an incident opens. It raises a responder's monthly cap and adds them to a pre-provisioned incident-responders group, whose custom role grants broader access.

```python
client = anthropic.Anthropic()

spend_limit = client.beta.organization.spend_limits.set(
    scope={"type": "user", "user_id": "user_01AbCdEfGh"},
    amount="500000",
    period="monthly",
)

member = client.beta.organization.rbac_groups.members.add(
    "rbac_group_01UvWxYzAbCdEfGhIjKlMn", user_id="user_01AbCdEfGh"
)
```

**The calls are well formed.** Both use the `client.beta` namespace. `set` takes a user scope and an `amount` given as a decimal string in minor units such as cents, and returns an object with `id` and `amount`. `members.add` takes the group ID and `user_id`, and its result has `user_id` and `rbac_group_id`.

**The earlier cap is never saved.** Read the member's limit with `client.beta.organization.spend_limits.effective.list` before calling `set`, and record it.

**Spend rollback is missing.** At incident close, the script has two cases to handle. It should restore the recorded cap, or, for a member who had no per-user override (a limit set on them individually) before the incident, delete the new one with `DELETE /v1/organizations/spend_limits/{spend_limit_id}`. The `id` that `set` returned is worth keeping for that path.

**Group membership is never removed.** The extra access is meant for the duration of the incident only. Add a closing step that calls `DELETE /v1/organizations/rbac_groups/{rbac_group_id}/members/{user_id}`.